If a client shortens or changes a pagination token between saving it and sending it, the Claude Platform Compliance API cannot decode it on the local session list or the local session messages endpoint. (Local sessions run on users' machines.) Tokens that came from another endpoint, or from under another parent organization, are just as unreadable there. Either endpoint responds with status 400 and type `invalid_request_error`, and the message is `The page parameter is not a valid cursor for this request.`